**The plugin-structure skill**

`plugin-structure` is a skill, at version 0.1.0, inside the plugin-dev plugin in Anthropic's GitHub repository anthropics/claude-plugins-official. A skill is a directory with a `SKILL.md` file whose description says when Claude Code should use it. This one is meant for requests to create or scaffold a Claude Code plugin, set up `plugin.json`, use `${CLAUDE_PLUGIN_ROOT}`, add commands, agents, skills or hooks, or configure auto-discovery. It also covers requests for guidance on directory layout, manifest configuration, file naming conventions and plugin architecture best practices.

```yaml
name: plugin-structure
version: 0.1.0
```